# How to install the `ant` CLI and sign in for Claude Managed Agents on macOS or Linux

Signing in with Anthropic's `ant` command-line tool is the recommended way to authenticate to the Claude API during local development with Claude Managed Agents (beta). These steps cover a macOS or Linux workstation. Code that runs in CI, or on a server with an identity provider, should use Workload Identity Federation instead.

**1. Get an account.** Sign up for a Claude Console account at platform.claude.com, or sign in to one that you already have.

**2. Install the CLI with one of three methods.** The install script works on macOS, Linux, and WSL:

```bash
curl -fsSL https://platform.claude.com/install/ant.sh | sh
```

Homebrew is an option on macOS:

```bash
brew install anthropics/tap/ant
```

Building from source needs Go 1.26.11 or later. The binary is placed in `$(go env GOPATH)/bin`, so add that directory to your `PATH` if it is missing:

```bash
go install github.com/anthropics/anthropic-cli/v2/cmd/ant@latest
export PATH="$PATH:$(go env GOPATH)/bin"
```

**3. Sign in.**

```bash
ant auth login
```

The command opens your browser. On the first sign-in, you pick an organization if you belong to several, and then you pick a workspace.

These steps apply to the Claude API. If you reach Managed Agents through Claude Platform on AWS or Claude Models on Google Cloud (Anthropic managed), use that platform's own setup steps and adapt the Claude API examples to it.